**Worked example: ingesting articles into MongoDB for a Claude RAG chatbot**

Suppose you have followed the Claude Cookbook's March 2024 tutorial on retrieval-augmented generation (RAG) with Claude and MongoDB up to the point where `combined_df`, a pandas DataFrame, holds tech news articles with their embeddings. On the MongoDB Atlas cluster page you have clicked "+ Create Database" and made a database named `tech_news` with a collection named `hacker_noon_tech_news`. Ingestion, meaning the loading of those rows into the collection, takes four operations in Python with PyMongo.

The first operation connects to the database and collection. The helper returns a `pymongo.MongoClient` for the URI it is given. If PyMongo raises `ConnectionFailure`, the helper prints the error and returns `None`.

```python
import pymongo
from google.colab import userdata

def get_mongo_client(mongo_uri):
    try:
        client = pymongo.MongoClient(mongo_uri)
        print("Connection to MongoDB successful")
        return client
    except pymongo.errors.ConnectionFailure as e:
        print(f"Connection failed: {e}")
        return None

mongo_client = get_mongo_client(userdata.get("MONGO_URI"))
db = mongo_client["tech_news"]
collection = db["hacker_noon_tech_news"]
```

The two names in brackets are the ones created in Atlas. Second, the collection is cleared so that the load starts fresh. This call deletes every record already in `hacker_noon_tech_news`:

```python
collection.delete_many({})
```

Third, the DataFrame is converted into dictionaries, one per row. Fourth, those dictionaries are written to MongoDB in a batch operation:

```python
combined_df_json = combined_df.to_dict(orient="records")
collection.insert_many(combined_df_json)
```

After the batch insert, the collection contains only the rows that were in `combined_df`, and the notebook goes on to define the vector search that the chatbot runs over them.